**`anthropic-beta: analytics-usage-cost-2026-08-24`**

`analytics-usage-cost-2026-08-24` is the `anthropic-beta` header value that Anthropic's example requests send to Get Token Usage By Dimension, the beta endpoint `GET /v1/organizations/analytics/usage`. It is paired with `anthropic-version: 2026-10-21`. The examples for the Claude API, Claude Platform on AWS and Google Cloud (Anthropic managed) all carry these same two headers, although their URLs and authentication differ.

```bash
-H 'anthropic-version: 2026-10-21' \
-H 'anthropic-beta: analytics-usage-cost-2026-08-24'
```